**Q: So with Anthropic's feature-dev plugin, I describe a feature and it starts writing the code right away, correct?**

No. The Feature Development Plugin, from Anthropic's `claude-plugins-official` repository, deliberately does not jump straight into code. It guides you through understanding the codebase, asking clarifying questions, designing the architecture and ensuring quality. Its README claims that this approach results in "better-designed features that integrate seamlessly with your existing code." In the 7-phase workflow, implementation is Phase 5, and it waits for your explicit approval before starting. Discovery, codebase exploration, clarifying questions and architecture design all come first.